`oncall-setup` is a skill, meaning a markdown instruction file that tells Claude how to do one job, in Anthropic's GitHub repository anthropics/oncall-kit. It bootstraps a Claude-assisted on-call for a channel or repo. Its work has five parts: discovering the available connectors, mining incident history into draft triage playbooks, interviewing the human for policy, validating against held-out incidents, and installing the scheduled routines. The repository is a reference implementation that is not maintained and does not accept contributions.